`/security-review` is a slash command that Claude Code ships by default, according to the README of anthropics/claude-code-security-review. A slash command is typed in Claude Code with a leading slash. The README says this one provides the same security analysis capabilities as the Claude Code Security Reviewer GitHub Action workflow, with the difference that it is integrated directly into the Claude Code development environment.